**Login credentials in computer use: format and warning**

Login credentials for a Claude API computer use task go in the prompt, with the username and password wrapped in XML tags such as `<robot_credentials>`.

```text
<robot_credentials>
username: demo_user
password: demo_password
</robot_credentials>
```

Supplying them carries a cost. Running computer use inside applications that require login increases the risk of bad outcomes from prompt injection. Review Anthropic's guidance on mitigating jailbreaks and prompt injections before you give the model any credentials.